**Q: Doesn't the claude-for-legal `oss-review` skill just take the license name from each package's metadata?**

No, metadata alone is not what it relies on. The `oss-review` skill, part of Anthropic's `ip-legal` plugin, instructs Claude to read the actual license text of each package. The instruction reads: "Read the actual license text, not just metadata — LICENSE files can be wrong, package metadata can be stale." It names two risks. A LICENSE file may be wrong, and the metadata attached to a package may be out of date. Reading the text is one of the steps the skill singles out in its open source compliance workflow, next to classifying each package by license family.